The Zoom Plugin in anthropics/knowledge-work-plugins is laid out in five parts:

```
.claude-plugin/plugin.json
.mcp.json
skills/
README.md
CONNECTORS.md
```

The file `.claude-plugin/plugin.json` is the Claude plugin manifest, and `.mcp.json` is the bundled Zoom MCP server definition. All plugin skills and their supporting references sit in `skills/`. The user-facing overview is `README.md`, and `CONNECTORS.md` holds notes on the bundled MCP connectors.